Luis switched Claude Code to the mode labeled Manual and wrote a script that should log tool calls only in that mode. He compares the incoming value with the word "manual", and the log stays empty.

The script is a hook, a command that Claude Code runs at lifecycle events with JSON on stdin. Its `permission_mode` field holds the current permission mode as one of six strings: `"default"`, `"plan"`, `"acceptEdits"`, `"auto"`, `"dontAsk"` or `"bypassPermissions"`. The Manual mode arrives as `"default"` and never as `"manual"`, which keeps scripts that match `"default"` working. Luis needs to change his comparison:

```python
import json, sys

data = json.load(sys.stdin)
is_manual = data.get("permission_mode") == "default"
```

Not all events receive `permission_mode`. A `PreToolUse` hook does, but a script shared across events has to handle the missing field.